Running shell commands, file edits and code in your own container does not require hosting the whole agent. Claude Managed Agents (beta) can leave the agent loop on Anthropic's side while an outbound-polling worker carries out `bash`, file operations and code in a container that you control. This split is the self-hosted sandbox, which an environment enables through `config: {type: "self_hosted"}`.